**`npm` plugin sources and `..` in `package`**

An `npm` source is one of the types a plugin entry can use in a Claude Code `marketplace.json`, the file that lists a marketplace's plugins and where to fetch each. Its `package` value must not contain `..`. When it does, `claude plugin validate` treats the object as matching no source type and reports the error `Invalid input` on that entry's `source`. The message says nothing about the two dots, so the `package` string needs a direct look.